**Our repo has its own conventions. How do I get Claude Code to understand the project and follow what my team has agreed on?**

Anthropic's "Claude Code: Foundations" webinar devotes one of its three topics to this and names three sets of tools. The first is `claude.md`, which serves as the project briefing for Claude Code. The second is a pair of commands, `/init` and `/clear`, which you use to manage context. The third is skills, plugins and sub-agents, which encode your team's standards and best practices. For the conventions your team has agreed on, that third group is the one the webinar ties to team standards.